**Q: I figured `name` on a Claude API federation rule was free text, like "Prod Deploy Pipeline". What does a valid one actually look like?**

`name` is a slug identifier made of lowercase letters, digits and hyphens, so capitals and spaces don't fit. The example response of Update Federation Rule (`POST /v1/organizations/federation_rules/{federation_rule_id}`) shows a conforming value:

```json
"name": "prod-deploy-pipeline"
```

A name is 1 to 255 characters long and unique within the organization, and a duplicate returns 409. One exception can block a rename. On well-known shared issuers (GitHub Actions, GitLab, Buildkite, Terraform Cloud, Google), if the rule's stored `match` does not yet constrain tenant identity, the rename request must also supply a conforming `match`.